**Workspace ID placement in Update Deployment: Google Cloud and AWS**

The workspace ID appears in a different part of the request in each cloud example of the beta Managed Agents Update Deployment endpoint, `POST /v1/deployments/{deployment_id}`. On Google Cloud (Anthropic managed), it is a segment of the URL path:

```
workspaces/$ANTHROPIC_GOOGLE_CLOUD_WORKSPACE_ID
```

On Claude Platform on AWS, it is the value of a header:

```bash
-H "anthropic-workspace-id: $ANTHROPIC_AWS_WORKSPACE_ID"
```

The Google Cloud example sends no `anthropic-workspace-id` header, and the AWS URL has no workspace segment.